Management at a crane-rental company has not yet decided which platform it will buy Claude through, but the developer has to start on an assistant that answers questions about load charts. He wants a way of reusing stored charts that is offered wherever the contract lands.

The widest choice is the Files API used through the Messages API. That is the one API through which the Files API is Available, for all models, on all four platforms: the Claude API, Claude Platform on AWS, Claude Models on Google Cloud (Anthropic managed), and Microsoft Foundry (hosted on Anthropic). Managed Agents covers only the first three, since it is not listed for the Files API on Microsoft Foundry.

He uploads each load chart, stores the `file_id` that comes back, and refers to it in a `document`, `image` or `container_upload` block of a Messages API request instead of resending the chart.